**Ending Anthropic's access to a bucket set up with CloudFormation**

You can cut Anthropic's access to an Enterprise Frontier Safeguards (EFS, Claude Platform beta) Amazon S3 bucket built with CloudFormation without losing the bucket or its key. The step can't be reversed by redeploying, though: running the template a second time leaves Anthropic without access, and your Anthropic account team needs to hear from you before a workspace picks the bucket again. The step itself is deleting the bucket's stack. Check your deploy command for its name, either `anthropic-storage-<organization ID>` when role names are fixed or `anthropic-storage-<RoleDigest>` otherwise.